# Running a hook script through `powershell.exe`

`powershell.exe` is the `command` value that lets a Claude Code command hook run a PowerShell script on Windows, with flags and the script path listed in `args`:

```json
"command": "powershell.exe",
"args": [
  "-NoProfile",
  "-ExecutionPolicy",
  "Bypass",
  "-File",
  "${CLAUDE_PROJECT_DIR}/.claude/hooks/block-rm.ps1"
]
```

`-NoProfile` skips loading your PowerShell profile, which lets the hook start fast. `-ExecutionPolicy Bypass` permits PowerShell to run the local script file, with one exception: Group Policy can still block it.